**The closing-checklist skill: purpose, file and inputs**

The corporate-legal plugin in Anthropic's claude-for-legal GitHub repository includes a skill, invoked as `/corporate-legal:closing-checklist`, that keeps an M&A deal's closing checklist. It tracks the status of each item, the critical path and the days left to close, and it reports what is blocking the deal. Its description lists the requests it is meant for: "closing checklist", "what's left to close", "checklist status", "add to the checklist", and a scheduled status pull.

Each deal has its own YAML file at `~/.claude/plugins/config/claude-for-legal/corporate-legal/deals/[code]/closing-checklist.yaml`. Four fields describe the deal itself: `deal_code`, `target_close`, `signing_date` and `last_updated`. Below them sit lists of items, such as `conditions_precedent`, whose IDs look like CP-001, and `closing_deliverables`, whose IDs look like CD-001. Every item records an `id`, `item`, `category`, `responsible` party, `due` date, `status`, `blocking` flag and `source` citation.

The skill calls itself self-updating, and that label refers to Mode 2. This mode starts when an upstream skill produces a finding that calls for action before closing. Three upstream outputs feed it:

- Findings from `diligence-issue-extraction` that are flagged for a closing action, meaning a consent, shareholder vote, board resolution, regulatory filing, release, escrow mechanic or pay-off letter.
- Items from `material-contract-schedule` that surface while the schedule is built: change-of-control provisions, anti-assignment clauses and MFN triggers.
- The output of `deal-team-summary`, the exec-tier brief that aggregates extraction findings.

According to the plugin's README, every output of the plugin is a draft for attorney review rather than a legal conclusion.